**Design note: where a Claude integration should get its user profile IDs**

*Context.* A service calls Claude through Amazon Bedrock and through Claude Models on Google Cloud (Google managed). Each request carries a user profile ID, which identifies the end customer behind it. The profiles are created in an organization on the Claude API.

*Question.* Can the service rely on the platform's response to validate an ID?

*Finding.* It can't. ID checking varies among the cloud platforms that offer Claude, and while some check the ID with each request, success on the two platforms used here carries limited information. Claude Models on Google Cloud (Google managed) does return a `400` when the ID is malformed, which catches a formatting bug. A response that succeeds, on that platform or on Amazon Bedrock, still leaves open whether the ID corresponds to any of our user profiles.

*Decisions.*

1. The service stores each ID when it creates the user profile and reads IDs only from that store. No ID is accepted from any other origin, so every ID sent belongs to a profile we created.
2. Only AWS accounts and Google Cloud projects that we linked to the profile-holding organization may attach an ID to a request. Deploying to a new account or project begins with linking it.
3. Tests don't treat a successful call as proof that an ID is ours. They compare the outgoing value, in the `anthropic-user-profile-id` header on Google Cloud or the `user_profile_id` body field on Amazon Bedrock, with the stored ID.